Every Friday, a developer at an agricultural cooperative unzips each plugin and hand-sorts it into "talks to outside systems," "acts on the laptop," or "just instructions." The Plugins API, available to Claude Enterprise organizations, already gives a summary along similar lines: `reach`, a single value for how far a version extends on members' machines and beyond.

| `reach` | When it applies |
| --- | --- |
| `remote` | The version declares an MCP server, a CLI, or something that counts as one. Nothing else it declares changes this. |
| `privileged` | It is not `remote`, and it meets a privileged condition (a hook, for example) or the server could not rule one out. |
| `contained` | Neither of the above; typically only skills, commands, and agents, with no file meeting a privileged condition. |

`reach` can also be `null`, which means unclassified.